A vendor of a library-catalog assistant serves Claude to a university press through Amazon Bedrock. The developer created the press's project, linked it to the press's user profile, and assumed the job was finished. Two steps remain.

The setup is Enterprise Frontier Safeguards (EFS), which keeps retained prompts and responses in storage the customer controls. Each end customer has its own Bedrock project, and onboarding ends with two AWS CLI commands run against that project. First, `aws bedrock put-project-data-retention-storage` records the S3 bucket and KMS key on the project. Then the project is enrolled:

```bash
aws bedrock put-trusted-access-program-project-enrollment \
  --program-identifier anthropic-efs \
  --project-identifier "$PROJECT_ID" \
  --opt-in enabled \
  --region us-east-1
```

The vendor repeats both commands for every end customer who uses EFS, which applies to the models that EFS covers.